**I'm new to AWS KMS and the Create key screen has a lot of choices. Which ones do I pick for a key Claude will use?**

For a Claude customer-managed encryption key (CMEK), open the AWS KMS console in the region you want, go to **Customer managed keys**, and click **Create key**. On the Configure key step, confirm these four settings:

- **Key type:** Symmetric
- **Key usage:** Encrypt and decrypt
- **Key material origin:** KMS
- **Regionality:** Single-Region key

The last two sit under **Advanced options**. After you click **Next**, the Add labels step asks for an **Alias**. A name such as `anthropic-cmek` works.